**Our Managed Agents setup uses dynamic workflows and costs more than I expected. Should I start by trimming the agent's config?**

Hold off on edits until you've read the workflow. With dynamic workflows in Claude's Managed Agents, the agent can start workflow runs, and the workflow it writes is what starts the run's agents. Those agents spend tokens, so the workflow is part of the cost picture. Read it before changing either the agent or your application code.

One caution: reading that workflow is itself a paid model call. It differs from pulling Usage and Cost Analytics API reports, which consume no tokens. If you're reviewing costs on someone else's behalf, get their approval for that call first.